**What do I put in place of 10.96.0.20?**

*I'm new to this. The example `closed` egress block for self-hosted Claude Managed Agents on Kubernetes has an `address` of 10.96.0.20. Do I keep it?*

Replace it with your own server's IP address. Sandboxes in `closed` mode have no DNS, so they can't resolve the server's name. Once the server is installed, print the address:

```bash
kubectl -n cma-server get svc cma-server -o jsonpath='{.spec.clusterIP}'
```

In `cma-values.yaml`, set the result as `address` on the `egress.closed.hosts` entry whose `name` is `cma-server.cma-server.svc`. One exception applies: when your server values file has `earlierNames: true`, the Service is called `cma-onprem`, and that name belongs in both the command and the `name` value.